The spreadsheet row holding an ID for a company's Amazon S3 bucket was overwritten at a pet grooming appointment service. The developer's idea is to send the original sign-up call again and copy whatever fresh ID comes back.

That call won't succeed. In Enterprise Frontier Safeguards (EFS, in beta), an External Storage is Anthropic's record of a bucket used for customer-owned storage, and the Claude Admin API rejects a second registration of a bucket that already has one. The lost value can be recovered by listing the organization's records instead:

```
GET /v1/organizations/external_storage
authorization: Bearer $ANTHROPIC_AUTH_TOKEN
anthropic-version: 2026-10-21
anthropic-beta: efs-2026-10-01
```

The token needs the `org:admin` scope and must belong to an account with the admin role. Among the listed records, the developer finds the existing registration for that bucket and notes its `id`, which starts with `estrg_`.